An engineer at a ski-resort booking company wants to show what reusing repeated context saves her agent, and she plans one test with the reuse on and another with it off.

Claude Managed Agents applies prompt caching itself, so Anthropic's own figure compares two prices for the same requests, not two settings. She can follow that method with recorded token counts:

1. Price every input token at the input price, leaving output tokens unchanged.
2. Price each session alone, with each request's prior prompt as a cache read and its new tokens as a 5-minute cache write.
3. Divide the first cost by the second.

Each request is priced for its own prompt length in both totals. For Claude Haiku 5.5's October 7, 2026 run of 79 scripted tasks, this factor was 1.7, and a second run on October 8 also gave 1.7.